**Runbook: changing a telemetry destination when Claude Platform workspaces change**

Use this runbook when a workspace is added or retired and OpenTelemetry API tracing has to keep up. In API tracing, Claude Platform traces are enabled by adding a telemetry destination and selecting workspaces for it. Either the Console or the Admin API can add the destination; `https://platform.claude.com/docs/en/manage-claude/opentelemetry/api.md` describes both routes.

**When a workspace is added**

1. Create the workspace by API and add its members by API. Both operations are documented at `https://platform.claude.com/docs/en/manage-claude/workspaces.md`.
2. List the existing telemetry destinations to find the one that should cover the new workspace. If none fits, create one.
3. Update the destination's workspaces to include the new one.
4. Send a test request for the destination.
5. Read `state` and `delivery_health` in the response fields for the destination, and record them in the change ticket.

**When a workspace is retired**

1. List the workspaces by API to confirm that you have the right one.
2. Review which destinations select it, and update their workspaces. Delete a destination that nobody needs any longer.
3. Archive the workspace by API.

**Reference**

The five request types used above (create, list, update, delete and test) belong to the telemetry destinations API, which handles destinations and their workspaces. Its reference gives every request field and response field, and it lives under a `beta` path:

```bash
curl https://platform.claude.com/docs/en/api/beta/organization/telemetry_destinations.md
```

Look up the meaning of a `state` or `delivery_health` value in that reference before acting on it.